**Confirming that a request reused the prompt cache**

To verify that prompt caching worked on a repeated Claude API request, look in the response's usage stats for the count of tokens that came out of the cache. The repeated call in the Claude Cookbook tutorial of August 14, 2024, made with `claude-sonnet-4-5`, showed 187,347 such tokens. The count appears under the name `cache_read_input_tokens`, available in the Python SDK on the response's `usage` object:

```python
# response comes from client.messages.create(...)
response.usage.cache_read_input_tokens
```